`BetaMessageParam` is the message type used inside a beta Message Batch in the Claude Go SDK. Such a batch is a group of asynchronous Messages API requests sent through `client.Beta.Messages.Batches` because it needs a beta feature. Each request's parameters are a `BetaMessageBatchNewParamsRequestParams`, and the `Messages` field of that struct holds `BetaMessageParam` values. Non-beta batches fill `Messages` with `MessageParam` instead.

```go
var messages []anthropic.BetaMessageParam // filled with the conversation
params := anthropic.BetaMessageBatchNewParamsRequestParams{
    Messages: messages,
}
```